A storage administrator who notices stale-looking files in an active Enterprise Frontier Safeguards (EFS, beta) bucket shouldn't tidy them up. While a workspace uses a customer-owned Amazon S3 bucket, the right move for files you can't keep is to contact the Anthropic account team, unless the organization is in the process of deleting the storage destination. Otherwise, leave every object Anthropic writes as it is, the leftovers in `slab/`, `slab-manifest/`, and `media/` included.